The Claude Code error `Invalid API key · Fix external API key` has two possible meanings. In the first, the API rejected a key that came from the `ANTHROPIC_API_KEY` environment variable or from an `apiKeyHelper` script, which is the command Claude Code runs to fetch a key. In the second, Claude Code blocked a key from `ANTHROPIC_API_KEY` before sending it. The message looks like this:

```text
Invalid API key · Fix external API key
```